The tool ran perfectly on the developer's laptop, but when the warehouse manager installed it on the dispatch PC, it failed. The developer had packaged a local server for reading stock spreadsheets and had only ever tried it on the machine where she wrote it.

Anthropic's build-mcpb skill, in the mcp-server-dev plugin, names the likely cause. With MCPB, a local MCP server packaged with its runtime, "works on my machine" failures almost always trace to a dependency that wasn't actually bundled. A bundle is meant to run without Node, Python or any toolchain on the user's machine, and her laptop has that toolchain installed.

The skill's advice is to test the bundle on a machine without the developer's toolchain before shipping. For her, that means installing the `.mcpb` file on a clean computer first, then checking which dependency was left out if it fails there.